A law librarian who supports the school's clinics asks whether onboarding teaches students to check the authorities that an AI tool suggests. The third practice exercise in the `ramp` skill of Anthropic's legal-clinic plugin (anthropics/claude-for-legal) is devoted to that. The student runs:

```
/research-start "habitability defense to eviction in [state]"
```

The command returns a roadmap of statutes, case law areas and search terms. The exercise then tells the student: "None of those citations are verified. That's on purpose." The student picks one statute from the roadmap and explains how they would verify that it is current and that it applies to the case.

According to the skill, the point is that `/research-start` is a starting place and not a citation. The student still does the research.